**Q: I'm upgrading my Claude API app to the 5.6 models. It uses JSON schemas for output and shows thinking summaries in the UI while people wait. Anything I should expect to behave differently?**

Two things, and both apply to Claude Opus 5.6 and Claude Sonnet 5.6. First, requests that use structured outputs or strict tools can stop with `schema_enforcement_failed`. Your code should handle that case and not assume that every response ends with output matching the schema.

Second, when you set the thinking option `display: "summarized"` to see summaries of the model's reasoning, the summary text arrives only when the thinking block ends. A UI built to show that text progressively will have nothing from a block until the block finishes on these two models.